On the first day of building a bookkeeping helper for freelancers, a developer writes the code that starts a conversation and finds that it has nothing to point at. In Claude Managed Agents (beta), the missing piece is the agent, a saved agent configuration. Creating it is step one of every flow, because a session requires a pre-created agent. The order is fixed:

```
POST /v1/agents      (CreateAgent)
POST /v1/sessions    (CreateSession)
```

In the Python SDK, the calls are `client.beta.agents.create` and then `client.beta.sessions.create`. The session refers to the agent through its `agent` field, and a bare string such as `agent="agent_abc123"` selects the agent's latest version. Raw HTTP requests to either endpoint need the header `anthropic-beta: managed-agents-2026-04-01`, which the SDK adds automatically for these calls.